**I used to manage a capability called Routines. I want it off so nobody runs Claude Code unattended. It only touches Claude Code, correct?**

It reaches further than Claude Code, and it has a new name. In custom roles on Claude Enterprise plans, Routines is now called Scheduled tasks. The capability lets members create scheduled and webhook-triggered routines that run Claude Code autonomously in the cloud.

Turning it off has two more effects. It disables scheduled tasks for Cowork in the cloud, where Cowork tasks run on Anthropic's infrastructure, and it disables scheduled routines in the new unified Claude experience that combines chat and Cowork. Check whether members rely on either before you switch it off.